**The reducer in the assistant-ui quickstart**

One reducer does the conversion from session data to chat content in the assistant-ui quickstart for Claude Managed Agents (beta). Its input is the session event log, where events are the messages exchanged between the application and the agent, such as user turns, tool results and status updates. Its output is the messages and tool cards in the chat. The chat itself is assembled from assistant-ui primitives.